**Q: Why does my Claude agent get pricier the longer it runs? Each step only does something small, so I expected a flat cost per turn.**

In a multi-turn agent on the Claude API, most tokens are a means to an end. A screenshot taken to decide where to click next is one example, and a thinking block that reasons its way to a tool call is another. Left alone, those intermediate tokens accumulate in the input of every subsequent turn, so the cost compounds instead of staying flat. A bulky tool result does the same: a 5,000-line ledger that lands in context on turn two keeps adding to later turns. Keeping this growth bounded is what agent-loop efficiency means.